Setup passed, and a developer at a pet-food subscription service now counts two copies of a private signing key: one in a scratch folder and one inside the deployment. The stack connects Claude Enterprise to an order-history MCP server, and the temptation is to delete both copies to tidy up.

Under the MCP tunnel option "Your own CA" on Docker Compose, the two copies of `ca.key`, the certificate authority's key, are handled differently. What happens to the working copy depends on where the CA came from:

- For a newly created CA, move `ca.key` from the directory where you created it to your secrets manager.
- For a reused CA, delete your working copy of `ca.key`.

The copy in `data/own-ca` stays where it is, because the setup component reads it. Anyone who can read `data/` can read that key.